A pet-adoption matcher summarizes shelter profile pages from links that volunteers submit. The developer wants to move to a 5-series Claude model and needs to know which candidates can still open those links.

Link reading comes from Claude Platform's web fetch tool, which retrieves full webpages and PDFs. Its supported 5-series models are:

- Fable: `claude-fable-5-2`, `claude-fable-5-1`, `claude-fable-5`
- Mythos: `claude-mythos-5-2`, `claude-mythos-5-1`, `claude-mythos-5`
- Opus: `claude-opus-5-6`, `claude-opus-5-5`, `claude-opus-5`
- Sonnet: `claude-sonnet-5-6`, `claude-sonnet-5-5`, `claude-sonnet-5`
- Haiku: `claude-haiku-5-5`

`claude-mythos-preview` is supported too, on the Claude API and Microsoft Foundry. With the Python SDK, the chosen ID goes in `model`:

```python
response = client.messages.create(
    model="claude-haiku-5-5",
    max_tokens=4096,
    messages=[{"role": "user", "content": "Summarize https://example.com/shelter/biscuit"}],
    tools=[{"type": "web_fetch_20260318", "name": "web_fetch"}],
)
```